Create Service Account Workspace Member is the Claude API endpoint that adds a service account to a workspace with a given `workspace_role`. Its method and path are:

```
POST /v1/organizations/workspaces/{workspace_id}/service_accounts
```

The one path parameter, `workspace_id`, is a string holding the ID of the workspace that the service account joins. The request body names the service account and the role it receives. Calls need an OAuth access token with the `org:admin` scope, and Admin API keys are not accepted.